**Q: We already use HTTP hooks all over our Claude Code config, so I figured I'd point `SessionStart` and `Setup` at our endpoint too. Any reason that wouldn't work?**

Yes: neither event supports `http` hooks. Claude Code has five hook types (`command`, `http`, `mcp_tool`, `prompt` and `agent`), and these two events accept the fewest:

- `Setup` supports only `command` hooks.
- `SessionStart` supports only `command` and `mcp_tool` hooks.

Prompt and agent hooks are therefore unavailable on both events as well. A `command` hook, which runs a shell command and receives the event's JSON on stdin, is the one type that works for both. `SessionEnd` differs from `SessionStart` here, since it does support `http` hooks alongside `command` and `mcp_tool`.